A custom deployment name or an inference profile ARN can be a model name that Claude Code does not recognize, even if Sonnet or Haiku sits behind it. As of Claude Code 2.1.312, unrecognized names like these get the shorter system prompt on four providers: Bedrock, Vertex, Foundry and Mantle. Anyone who wants the full prompt for those names can keep it by setting this variable to `0`:

```
CLAUDE_CODE_SIMPLE_SYSTEM_PROMPT=0
```